**Blocked extensions for MCP App downloads**

*Which file extensions won't Claude let an MCP App download?*

When an MCP App (an interactive UI that an MCP server renders in Claude) sends a file through `app.downloadFile`, the extensions that Claude blocks include:

* `.exe`
* `.bat`
* `.js`
* `.jar`
* `.dmg`
* `.lnk`

Treat these six as examples and not as the complete set. The blocked list covers programs, installers, shortcuts, and some script types. Claude refuses a file whose name ends in a blocked extension, so a `uri` such as `file:///setup.exe` or `file:///tool.jar` is refused. Calling `app.downloadFile` requires `@modelcontextprotocol/ext-apps` 1.1.2 or later.